A game studio already lets Claude query its crash-report database through a connector that someone set up last quarter. Now a second developer wants another connector for the build farm, and he plans to paste the setup commands exactly as written.

He should check names first. If an install of the Claude Enterprise MCP tunnel stack is already called `mcp-tunnel`, reusing that name can replace the stack that is running. The existing install stays untouched, and the new one gets a different name, such as `mcp-tunnel-3`.

From then on, wherever a step or command says `mcp-tunnel`, he substitutes `mcp-tunnel-3`. That holds during setup and in later work too. The substitution applies only to the new install; commands aimed at the crash-report install keep the original name.